You want to move your Claude Desktop data to a new computer, but you can't find anything to select for exporting it. With Claude for Government, begin by updating Claude Desktop, and after that ask your administrator, since this move is an optional feature that the administrator can turn on. The missing control is the Export button, whose place is the Import and export page under Settings.